A grant writer at a small nonprofit spent half an hour polishing one prompt, expecting Claude to return a finished proposal. The draft had a good opening and a weak budget narrative, and he nearly gave up and wrote the whole thing himself.

A first prompt to Claude rarely produces a perfect result, and that is normal. Effective users think of the initial prompt as the start of a conversation, not a one-shot request, and they treat the first draft as a starting point. The routine has three parts: review what Claude produced, identify what is working and what isn't, then refine.

Applied to his proposal, that means telling Claude to keep the opening, explaining what the budget narrative lacks, and reviewing the next version the same way.